The desktop extension allowlist applies to organizations whose staff use the Claude Desktop app. An Owner turns it on under Organization settings > Connectors > Desktop and then adds the extensions that the organization approves. Turning it on has a side effect: anything installed beforehand is removed and has to be reinstalled. Anthropic's guidance for nonprofits on Team and Enterprise plans is therefore to pick a quiet time for the change.